Section 9.4.2, Analysis of the Primary Efficacy Endpoint(s), of the protocol template in the anthropics/healthcare clinical-trial-protocol skill asks, for each primary endpoint, for a definition of the measurement or observation and how it is calculated, if not readily apparent. It asks for the scale (nominal/binary/categorical, ordinal or interval) and whether the endpoint is a single endpoint/summary measure or a repeated measure. Endpoints that share the same analytic issues can have their statistical approach described as a group.